Three openings sit in front of Marcus, a registered nurse hoping to move into clinical education. He needs to decide which one fits best, rewrite his resume and cover letter for it, and get ready for the interview that might follow.

Parcel, a job-search plugin made by Simon Ho and listed in the Claude marketplace, covers each of those steps according to its listing. The listing says users can "Compare job roles, tailor resumes and cover letters, and prepare for interviews using your saved career profile and job details."

Going by that description, the work draws on two things: the user's saved career profile and the details of the jobs. For Marcus, Parcel would use his saved nursing background and the three postings to compare the roles, tailor his application documents and prepare him for the interview. The listing is at https://claude.com/marketplace/plugins/parcel.